**Two courses for Claude rollout planning**

"Driving adoption at your organization" is a course that comes with customizable templates for change management. "Deploying Claude Enterprise with confidence" is a course for Enterprise plans, and it teaches the five decisions that shape a rollout. The Claude for nonprofits admin guide lists both as key resources for Foundation, the first rollout phase, which covers technical setup and access.